**Q: We paused a couple of agents last week, after our most recent backup of self-hosted Claude Managed Agents. They'll stay paused if we restore that backup, won't they?**

They won't. A database restore lifts agent pauses that were applied after the backup, and this covers pauses triggered by risk detection as well as the ones your team set.

In your situation, follow the procedure called "Keep a pause through a database restore." It directs you back to the regular restore steps at the appropriate point. The only time to skip it is when you're certain of two things: no agent has been paused since the backup, and no sandbox has been force-stopped since the backup. If you have doubts about either one, use the procedure.